**I figured I could run the tool-call test right after deploying the renewed certificate. Am I skipping something? It's a Claude Enterprise MCP tunnel with our own server certificate and a new CA.**

Yes, one step sits in between: making sure the old certificate is no longer being served. Deploying the new certificate and retiring the old one are treated separately.

How you do it depends on the install. On Helm, perform a rollout restart in each cluster and wait for the old pods to disappear. On Docker Compose, each host needs either a confirmed certificate reload in the proxy logs, timed after you copied the new files, or containers that you created again after that copy. Test the tunnel with a tool call only when every install serves the certificate from the new certificate authority (CA).